**Someone on my team edited a federation rule. Does the Claude API show when and who, or only the creation date?**

It shows more than the creation date. The example response of the beta Get Federation Rule endpoint (`GET /v1/organizations/federation_rules/{federation_rule_id}`) carries three pairs of timestamp and actor fields, for creation, update and archiving:

```json
{
  "created_at": "2024-10-30T23:58:27.427722Z",
  "created_by_actor_id": "created_by_actor_id",
  "updated_at": "2024-10-30T23:58:27.427722Z",
  "updated_by_actor_id": "updated_by_actor_id",
  "archived_at": "2019-12-27T18:11:19.117Z",
  "archived_by_actor_id": "archived_by_actor_id"
}
```

For your question, check `updated_at` and `updated_by_actor_id`. Pass the rule's `fdrl_...` ID in the path and authenticate with an OAuth access token that has the `org:admin` scope. Admin API keys are not accepted on this endpoint.